# Briefing: verifiable components in How We Claude Code, phase 3

**Subject.** The final phase of How We Claude Code, a workshop in Anthropic's anthropics/cwc-workshops repository on GitHub, lives in the folder `phase-3-verify/`. It demonstrates what the workshop calls a verifiable component architecture.

**The app.** The demonstration is a todo app on Vite and React. Earlier phases of the workshop deal with a bill-splitting app, and the todo app is separate from it.

**The architecture.** Every unit in this architecture makes three declarations:

- **Fixtures.** In general testing usage, these are prepared setups or data used for a check.
- **Invariants.** In general usage, these are conditions that are expected to remain true.
- **A machine-readable DOM contract.** The DOM (Document Object Model) is the structure a browser holds for a page.

The contract can be observed at runtime, while the app is running, by an agent or by CI, which stands for continuous integration.

**Checks from the command line.** Two commands in the `phase-3-verify` project run checks:

```sh
bun run verify       # run the verification matrix headlessly
bun run typecheck
```

The first, `bun run verify`, executes the verification matrix headlessly, meaning with no visible interface. The second, `bun run typecheck`, performs the type check.

**Documentation.** An in-depth tour of how the verification system works is in `phase-3-verify/docs/verification.html`. The full design write-up is in `phase-3-verify/README.md`.